**If `/compliance-check` in Anthropic's legal plugin says "Proceed", that counts as legal advice and we can skip the lawyers, right?**

No. The `/compliance-check` skill in the Legal Productivity Plugin, from Anthropic's anthropics/knowledge-work-plugins repository, carries an explicit notice that it "assists with legal workflows but does not provide legal advice." It says that its compliance assessments should be reviewed by qualified legal professionals. The notice adds a second warning: regulatory requirements change frequently, so current requirements should always be verified with authoritative sources. A "Proceed" summary is therefore an assessment for a qualified professional to review, and the rules it cites still need checking against current authoritative sources.